To support the closing figure of an account schedule, Claude is told to use the general ledger (GL) balance at the period-end date. The opening figure has two permitted supports: it can be tied to the prior-period close package, or to the GL balance as of the date the prior period ended. These rules for the two balances come from the roll-forward skill, which belongs to the month-end-closer plugin in Anthropic's anthropics/financial-services repository.